**A detached HEAD is enough after a custom clone**

A script that replaces cloning in a Claude Code self-hosted environment can finish on a detached HEAD, because creating the session's working branch is the runner's job and happens on top of whatever was checked out. What this script, the `checkout` lifecycle hook, does owe the runner is a working tree at the requested revision in the right location. That location is given in `CLAUDE_RUNNER_CHECKOUT_PATH`. Team and Enterprise plans have self-hosted environments as a public beta.